Smart Reports MCP, announced in beta on Dec 17, 2026 for eligible Claude Enterprise organizations, gives admins two abilities. They can ask Claude, in a regular chat, how their organization uses Claude. They can also compare the answers they get with data from their own connectors; Anthropic's changelog gives a CRM (a customer relationship management system) as its example of such a connector.